**The `Claude/Projects` folder in a data copy**

`Claude/Projects` is a folder that Claude Desktop on third-party (3P) can create inside a folder that an administrator lists in `allowedWorkspaceFolders`. It holds the files that the user added to projects. In Claude Desktop 20.24353.0 or later, an administrator who copies a user's data to a new device includes any such folder and places it at the same path there.